**`USE_BUILTIN_RIPGREP` in Claude Code**

`USE_BUILTIN_RIPGREP` is the variable that controls opting out of Claude Code's built-in ripgrep. Claude Code 1.0.84 began using built-in ripgrep by default, and setting the variable to 0 turns that behavior off. Earlier, Claude Code 1.0.73 had added Linux support for Alpine and musl-based distributions, with the condition that ripgrep be installed separately.

```
USE_BUILTIN_RIPGREP=0
```